**Q: When a deployed backend talks to the Claude API with no human logged in, whose identity can it use?**

It can act as a service account. In a Claude Console organization, a service account is an identity for a program instead of a person, and the organization holds service accounts alongside its members and Developer API keys.

Code acts as a service account when it authenticates in either of two ways:

* with a service account key
* through Workload Identity Federation

Both routes lead to the same kind of identity. If your backend uses one of them, its calls come from a service account and not from one of the organization's human members.